A wedding planning platform's developer has only ever made standard Claude API calls. Now a venue chain wants to pay Anthropic directly for the seating and menu suggestions that its staff request, and the developer asks how an app opts in to a capability that is still prerelease.

The mechanism is a beta header. On the Claude API, beta headers give access to experimental features and new model capabilities before they become part of the standard API. The capability that the venue chain wants is Linked billing, a feature of Claude Platform OAuth that bills an app's Claude usage to the customer's own Claude organization. Its required header is:

```
user-profiles-billing-2026-10-01
```

The platform sends it on requests that include `billing_policy`, and other requests don't need it. Behavior can change during the beta, which might not be suitable for production use.